# Code review: an AWS region is not an inference location

The pull request below uses the Python SDK with Claude Platform on AWS, the Anthropic-operated Claude platform accessed through AWS. Its description reads, "Run inference in the US by using our `us-west-2` workspace."

```python
from anthropic import AnthropicAWS

client = AnthropicAWS(aws_region="us-west-2")
message = client.messages.create(
    model="claude-opus-4-5",
    max_tokens=1024,
    messages=[{"role": "user", "content": "Hello!"}],
)
```

**Comment 1: the region doesn't do what the description says.** A workspace's AWS region selects the gateway endpoint we call and scopes AWS-side resources such as IAM, CloudTrail, and billing. Where the model runs is a separate matter. Pinning it takes `inference_geo` on each request or a default configured on the workspace.

**Comment 2: adding the parameter alone will break this call.** `inference_geo` works on Claude 4.6 and later models. Claude Opus 4.5 is older, so sending the parameter with `claude-opus-4-5` returns a 400 error. The model has to change in the same commit.

**Suggested version**, using Claude Opus 5.6 and reading the region from `AWS_REGION`:

```python
from anthropic import AnthropicAWS

client = AnthropicAWS()
message = client.messages.create(
    model="claude-opus-5-6",
    max_tokens=1024,
    inference_geo="us",
    messages=[{"role": "user", "content": "Hello!"}],
)
print(message)
```

**Comment 3: please state the cost in the description.** The platform offers two geographies. Global has standard pricing and can send inference to any Anthropic-operated data center in the world. US confines inference to US data centers and is billed at a 1.1x multiplier, which is the rate that the suggested version pays.